Where your user profiles are stored decides which Anthropic organization to use when offering customers zero data retention (ZDR) on Amazon Bedrock. Profiles in an organization on the Claude API mean you link the AWS account to that organization, a choice to get right because self-service unlinking doesn't exist. Profiles on Claude Platform on AWS mean asking the Anthropic account team how to get ZDR. Having no organization, as can happen when Claude is used only through Bedrock, means the admin signs up free in the Verification Portal as **Company or organization** ahead of the access request; the profiles are then created in it.